**Banned versus discouraged: standalone MCP server requests**

An MCP (Model Context Protocol) server that sends `sampling/createMessage` from a background task, with no client request in progress, does something that SEP-2260 prohibits with **MUST NOT**. The same ban covers unprompted `roots/list` and `elicitation/create` requests, though not pings. A milder outcome was on the table when that proposal was created on 2026-02-16: **SHOULD NOT** wording, under which the pattern would have been frowned on yet still allowed. SEP-2260 called that option soft deprecation and rejected it. Protocol changes made after the proposal became Final appear in the current specification.